To use a feature of the Zoom Windows Meeting SDK, such as audio, chat or video, a program obtains a controller or helper object, writes a listener class that receives the feature's events, then attaches the listener and invokes methods on the controller. Obtaining the controller follows the singleton pattern, and the listener follows the observer pattern. The Zoom plugin in Anthropic's knowledge-work-plugins repository calls this sequence "The Universal Pattern" in its architecture guide and states that all SDK features follow these three steps.